**One crowded slide in an otherwise good deck**

Ben sells scheduling software to dental groups. Claude has built him a proposal deck, and he likes six of the seven slides. The pricing slide is the exception: fees and support terms are jammed together, and he expects the buyers to slow down there.

He does not need to request a new deck. A follow-up prompt in the same Claude conversation can give a single slide its own pass, naming the problem and the specific changes:

```
The pricing slide is too dense. Split the implementation fee and the annual subscription into separate line items, and move the support details into a smaller note at the bottom. Keep the layout consistent with the rest of the deck.
```

Afterward Ben verifies the amounts against his pricing documents, since a pricing line can come from an older version of a file.